Claude has just launched Gustavo's karaoke app on a simulated TV, and he wants to browse songs and try the search box himself. He presses the arrow keys and wonders how to steer.

An Apple TV simulator in the iOS Simulator pane of Claude Code Desktop (public beta, macOS; Claude Desktop v18.35363.0 or later for tvOS) takes two kinds of input. He can click the buttons on the remote shown next to the TV screen. For the keyboard, he has to click the TV screen first; after that, the arrow keys move, **Return** selects, and **Esc** goes back. To search, he selects the text field and types.

His app also opens a menu on a long press and scrolls lyrics with a swipe. Those two gestures have to be tested on a physical Apple TV.